**Timeline of an ERP rule project with tres-erp-rule-suggestions**

The tres-erp-rule-suggestions skill from the TRES Finance plugin walks a crypto organization through building ERP accounting rules on Tres Finance. Several of its instructions belong to particular moments.

**Before the first session.** Two things must be in place: a working installation of Claude Code, and a tres-finance MCP server that provides GraphQL access to the Tres Finance API, configured and connected to the target organization. The skill is then installed by creating a directory with `mkdir -p` and copying SKILL.md into it, either `/path/to/project/.claude/skills/erp-rule-suggestions/` at project level or `~/.claude/skills/erp-rule-suggestions/` at user level.

**While gathering data.** Claude collects both classification activities and custom activity labels and combines them in one list called "TAGS". The skill says the rule engine treats them as interchangeable, so Claude never shows them as two categories.

**Before designing rules.** The presync report is exported to understand the current state. The skill regards this report as the ground truth.

**Whenever a structural mismatch appears.** If the chart of accounts is not structured in line with the organization's cost basis mode, Claude must always offer to change the cost basis strategy to fit the chart that already exists. In the skill's words, this is "often the cleanest path."

**After applying rules.** The presync report is exported again, this time to validate coverage. The key signals to check are `no_account_matched` errors, how transactions are distributed across `COA Mapping Rule`, and clearing account net balances.